At a neighborhood library, the events coordinator has designed Instagram images for a reading series. A regular visitor with low vision mentions that pale text on photos is hard to make out, and the coordinator notices that a date gets cut off on her phone. She wants the images checked before the next batch goes up.

The relevant skill is `instagram-feed-accessibility`, included in Instagram Posts Skills - Automations.app, a plugin in the Claude marketplace. Its listing says the skill reviews static Instagram images and carousels (multi-slide posts) for visual accessibility, faithful alt text, readable typography, contrast, caption support and mobile cropping. Alt text is the written description attached to an image. The visitor's complaint falls under contrast and readable typography, and the clipped date falls under mobile cropping, so both of the coordinator's concerns are among the things the review is described as covering.